To tell a customer from an agent, a cobrowse token carries a `role_type` value in its payload: 1 marks a customer and 2 marks an agent. The header does not vary by role, and is always `{"alg": "HS256", "typ": "JWT"}`. Neither party is exempt from authenticating, since the Zoom Cobrowse SDK needs a JSON Web Token (JWT) from customers and from agents alike, as the cobrowse guide in the Zoom plugin for Claude explains.